`onSharedAudioRawDataReceived(AudioRawData* data)` is a callback on `IZoomVideoSDKDelegate` in the Zoom Video SDK for Windows. It delivers shared audio, which is the sound from a screen share that includes audio. An application can handle this audio separately if needed. In the Zoom plugin's Raw Audio Capture example, the override in the delegate class holds only a comment:

```cpp
// Shared audio (from screen share with audio)
void onSharedAudioRawDataReceived(AudioRawData* data) override {
    // Handle shared audio separately if needed
}
```